**Q: My MCP server lives on an internal network. Do I really have to open a public port before Claude can use it?**

No. MCP tunnels on Claude Platform are built for this case: Claude calls your private MCP (Model Context Protocol) server through a tunnel, and nothing on your side listens on a public port. In the Docker Compose quickstart setup, for example, a sample server becomes reachable from Claude at a hostname under your tunnel's domain while staying off the public ports of the host.

The feature is in research preview, so you have to ask for access before trying it. Submit the request at https://claude.com/form/mcp-tunnels. Claude Enterprise has its own separate guide for MCP tunnels.